`/schedule [description]` manages cloud scheduled tasks from Claude Code. These tasks were formerly called routines, and the alias `/routines` still reaches the command. With it you can create a scheduled task, update one, list them, or run one. Setup happens as a conversation in which Claude walks you through the steps. You can also ask about a scheduled task's recent runs.

```text
/schedule
```